The `/oss-review` skill in Anthropic's claude-for-legal ip-legal plugin notes that its memo, and any dependency list it reviewed, may be privileged, confidential or both, and that the output inherits that status. It says to distribute the memo only within the privilege circle. The work-product header, which the skill prepends from the practice profile, should be stripped before any external delivery, including before attaching the memo to an engineering ticket outside the privilege circle.